A SaaS vendor's promise not to train on customer data can be empty. This happens when the model provider underneath has terms that say the opposite and the SaaS vendor never passed its commitment along to that provider. Every handoff from one layer of an AI stack to the next carries this exposure, which is called flow-down risk in the `vendor-ai-review` skill, a vendor contract review skill published in Anthropic's claude-for-legal GitHub repository.